**All I have so far is an environment, `env_abc123`. Is that enough to open a session in Claude Managed Agents?**

Not yet. A session points at two existing things, an agent and an environment, so the CreateSession body requires both `agent` and `environment_id`. Call CreateAgent first. That request defines the model, system prompt, tools, MCP servers and skills as top-level fields of the agent. Then reference the agent's ID next to your environment's ID:

```json
{
  "agent": "agent_abc123",
  "environment_id": "env_abc123"
}
```

In the Python and TypeScript SDKs, the order is `client.beta.agents.create` and then `client.beta.sessions.create`. Managed Agents is in beta. The SDK adds `anthropic-beta: managed-agents-2026-04-01` to both calls, and raw HTTP requests must send that header themselves.